**Letter to a colleague: you limited one side, so who has to be eligible?**

Hi Dana,

You asked whether your two features built on Claude can count as non-promptable when neither locks down both input and output. They can. An offering is promptable only when your customers (end customers) can give Claude open-ended instructions and get open-ended output too. A reliable limit on a single side, enforced by your product, makes it non-promptable.

Your meeting recap limits the instructions: you write them, and attendees get a summary. Your shopping assistant limits the output: shoppers ask in their own words, but all they get back is your listings.

The label doesn't give you one eligibility rule, though. For a non-promptable offering, who has to be eligible depends on what you offer and where it runs.

If you offer Enterprise Frontier Safeguards (EFS) on Claude Platform, you can serve all of the offering's end customers, and only those who store their own safety data and review their own Safety Cases need to be eligible.

Running EFS on a cloud platform is a separate case, and Claude Platform on AWS belongs to it despite the name. Begin with the requirements for each kind of offering.

For zero data retention (ZDR), which you can offer on certain models, ask your Anthropic account team how the eligibility check applies to a non-promptable offering.

So before you promise anything to a customer, write down three things for each feature: which side it limits, whether you're offering EFS or ZDR, and which platform it runs on.

Best,
Marek